**Q: This always trips me up: how do you describe a company in a teaser when you can't say who it is? Does Anthropic's Investment Banking plugin give any guidance?**

It does. The plugin's teaser skill, in the anthropics/financial-services repository, sets the company description at 2-3 sentences and asks it to cover three things. It says what the company does, without naming it. It states the market position, with phrasings such as "a leading provider of..." or "a top-3 player in...". And it gives the geography at region level, not city level. A teaser in this skill is an anonymous one-page summary for a sell-side M&A process, so each element tells buyers about the business while leaving its identity unstated.